A data analyst is building a report on an agent's stored memories and needs to know which columns she can fill. Her input is the `items` list returned by `anthropic_beta_bedrock_memories`, a data source in the Anthropic Terraform provider.

Each item has ten read-only fields: `content`, `content_sha256`, `content_size_bytes`, `created_at`, `id`, `memory_store_id`, `memory_version_id`, `path`, `type` and `updated_at`.

The `type` field is either `memory` or `memory_prefix`. A `memory_prefix` item groups deeper memories when the listing uses `depth = 1`, so she filters on `type` to keep actual memories in her report.

```hcl
data "anthropic_beta_bedrock_memories" "top" {
  memory_store_id = "memstore_..."
  depth           = 1
}

output "memory_paths" {
  value = [for m in data.anthropic_beta_bedrock_memories.top.items : m.path if m.type == "memory"]
}
```